A SPIFFE token ready for exchange with the Claude API names Anthropic as its audience, identifies the workload, and points to the issuer Anthropic has on record. After decoding the JWT-SVID during a Workload Identity Federation check, look for `https://api.anthropic.com` among the values of `aud`. The workload's SPIFFE ID belongs in `sub`, and the OIDC Discovery Provider URL that was registered as the federation issuer belongs in `iss`.